**Testing a token with `best_effort` mode**

`mode: "best_effort"` is a debugging aid for fallback credit, the Claude Platform beta (`fallback-credit-2026-07-01`) that lets a refused request be retried on another model without paying to cache the conversation twice. Send the credit token with this mode in a test request, then read the `reason` field in the response to learn what the problem is. The test isn't free: Claude Platform bills that request.